An `ftp://` address, a malformed address, and a 300-character address all fail in Claude Platform's web fetch tool, though not under the same code. The tool takes only HTTP(S) URLs, so another scheme counts as bad input, as does a malformed URL, and both produce `invalid_tool_input`. Length has its own ceiling of 250 characters, and an address beyond it produces `url_too_long`.